**Q: Headcount and store counts in the datapack-builder skill: what format?**

They use the plain number format `#,##0`, with commas and no $ sign. This is Rule 2 of the datapack-builder skill in Anthropic's Investment Banking plugin, which covers operational data, meaning figures that count things rather than measure money. The words that trigger the rule are units, stores, locations, employees, customers, square feet, properties and headcount. When one of these values is negative, it appears in parentheses, as (123), so that it stays consistent with the rest of the table.